# Worked example: planning inventory from two CSV files

The inventory-planner skill in Anthropic's Small Business plugin includes a worked example about Okonkwo Mechanical, which stocks common parts on its trucks and in its shop and has no Shopify store. Ray exported two CSVs from his supply-house portal and counted the shop shelf on a Saturday.

CSV is a fully supported first-class mode, as two files or one. The sales history has one row per sale or per item-day:

```
sku, date, units_sold
```

The stock file looks like this:

```
sku, name, on_hand, unit_cost, vendor, lead_time_days, on_order
```

Column names need not match. The skill maps whatever the owner's system produced and reports the mapping back, so a wrong guess can be caught before it turns into a purchase order.

**The count date.** The as-of date of a stock count is almost never in the file, and the skill says it separates a correct stockout date from one that is two weeks late. Ray confirmed 3/15.

**Lead times.** All were missing. The skill asks once per vendor and remembers; Ray gave Ferguson 3 days and Watsco 10 days. Had units on order been missing, the skill would chase them, because that gap causes real over-buying.

**Quality checks.** Before any math, the skill looks for negative stock, sales without a stock record (or the reverse), duplicate SKUs with different names, history shorter than 28 days, and zero-sales stretches coinciding with zero stock. The data held 84 SKUs and 120 days of usage history. Six SKUs had usage but no stock line, being parts pulled straight to jobs and never shelved; they were excluded and reported. Two negative counts, both compressors, were flagged and recounted.